The `eager_input_streaming` key sits at the top level of a Python tool definition dict for the Claude API, beside `name`, `description` and `input_schema`. With the value `True`, large inputs such as a file's `contents` stream out as they are generated. The cost is that the server no longer validates that tool's input, which leaves the client responsible for validating it before the tool runs.

```python
tools = [
    {
        "name": "write_file",
        "description": "Write text to a file at the given path",
        "eager_input_streaming": True,
        "input_schema": {
            "type": "object",
            "properties": {
                "path": {"type": "string"},
                "contents": {"type": "string"},
            },
            "required": ["path", "contents"],
        },
    }
]
```